`stop_details.resumption` can take the type `available_on_other_model` at a refusal. The field belongs to Resumable Messages, a Claude API beta (header `resumption-2026-10-08`) in which another model can take over a refused turn as a fallback. The type is distinct from `available`, which means the turn can be resumed with the token given, and from `unavailable`. New types can be added, so code should test for `available` explicitly. When `stop_reason` is `refusal`, the application must not run that response's tool calls, and it follows the feature's rules for refusals and fallback.